A finance partner at a freemium invoicing company is preparing for a quarterly meeting. She must show whether happy usage is turning into money, and whether customers are in fact happy.

Two L1 health categories in the metrics-review skill, from the product-management plugin in Anthropic's knowledge-work-plugins repository, cover this. Monetization asks whether value is translating to revenue. It includes free-to-paid conversion rate (for freemium products), MRR and ARR (monthly and annual recurring revenue), ARPU and ARPA (average revenue per user or account), expansion revenue from existing customers, and net revenue retention, which counts both expansion and contraction. Satisfaction asks how users feel about the product. It includes NPS (Net Promoter Score), CSAT (Customer Satisfaction Score), support ticket volume and resolution time, and app store ratings and review sentiment. She can put the first group on her revenue slide and the second beside it.